An answer that falls outside a column's list of options has two possible outcomes: it is re-classified, or it is bumped to `needs_review` so that a human decides. The check covers every `answered` value in each `classify` column, the column type whose schema entry defines an `options` list. It runs after all document rows are filled in, as part of the normalization pass of `/tabular-review`, a skill in the corporate-legal plugin of the anthropics/claude-for-legal repository.